A meeting-notes app sends traffic from forty business customers through a single Claude workspace and holds their safety data in its own bucket. The developer wonders how Anthropic can know which customer a request came from, since the customer names exist only in the app's database.

User profiles solve this under Enterprise Frontier Safeguards (EFS), the Claude Platform feature that stores safety data in a bucket held by the vendor or the customer. Offering EFS to customers is in beta. A single workspace with EFS on can carry requests from many customers, and for that reason every request includes the ID of a user profile.

A user profile is an API record. It lets Anthropic separate the requests of one customer or application from the vendor's own requests and from those of the vendor's other customers.